# Lookup table: from thrown error to screen behavior

Use this table when writing failure handling in a Swift app built on Claude for Foundation Models, the beta package that exposes Claude through Apple's Foundation Models framework on the OS 27 betas. Errors come in three families: Apple's `LanguageModelError`, the package's `ClaudeError`, and a type that the package keeps non-public.

| What happened | What the app catches |
| --- | --- |
| Rate limit (HTTP 429) or overload (HTTP 529) | `LanguageModelError.rateLimited` |
| The configured timeout passed | `LanguageModelError.timeout` |
| Request over the size limit (HTTP 413) | `LanguageModelError.contextSizeExceeded` |
| Invalid request whose message includes the word `context` | `LanguageModelError.contextSizeExceeded` |
| `generating:` used with a model lacking structured output | `LanguageModelError.unsupportedGenerationGuide` |
| Authentication failed | `ClaudeError.missingCredential` |
| Authentication failed under App Attest | `ClaudeError.attestationFailed` |
| Other invalid requests, permission errors | The non-public type |

**Busy service.** After `.rateLimited`, apps commonly take one of three routes: let Apple's `SystemLanguageModel` answer that turn, put the request in a queue, or offer the user a retry.

**Long prompts.** The name `.contextSizeExceeded` suggests that it covers an oversized prompt, but the usual prompt-too-long error is not mapped to it. That error lands in the last row.

**The last row.** Because the type cannot be named in your code, only a general `catch` receives it, and `localizedDescription` carries the API's message. Transport errors end up in the same clause.

**Typed output.** `generating:` is the argument that asks for a `@Generable` Swift value. The `.unsupportedGenerationGuide` error is thrown so that the request does not silently degrade. Every compiled-in `ClaudeModel` constant has the structured output capability, so when this error appears, check the capabilities of a `ClaudeModel` that you declared yourself.